Knowing a valid model ID doesn't settle whether an AWS account may use the model. Claude in Amazon Bedrock serves `anthropic.claude-opus-5` (Opus 5), `anthropic.claude-opus-5-5` (Opus 5.5), `anthropic.claude-sonnet-5-5` (Sonnet 5.5) and `anthropic.claude-haiku-5-5` (Haiku 5.5) on the `bedrock-mantle` endpoint, yet none of the four is marked Open, the status of models available to every Bedrock customer. A developer planning to call one of them looks up its criteria in the AWS console, on the page named Amazon Bedrock model access.